Logging middleware at a used-car marketplace records which Claude model wrote each listing by reading `model` from the outgoing request body. For one service the column is always empty.

That service calls Claude Models on Google Cloud (Google managed), where Google operates Claude models on its Agent Platform. This offering takes the model from the URL, in the path segment shown here:

```
.../publishers/anthropic/models/{model}
```

The other services call Claude Models on Google Cloud (Anthropic managed), whose request format is the same as the Claude API's, with `model` in the request body.

The middleware therefore needs two lookups. For Anthropic managed requests it keeps reading the body field. For Google managed requests it takes the value that follows `models/` in the path, stopping before the `:rawPredict` or `:streamRawPredict` suffix that ends the URL.